**Authentication precedence in Claude Code**

Authentication precedence is the order Claude Code follows when several credentials are present:

1. Cloud provider credentials
2. `ANTHROPIC_AUTH_TOKEN`
3. `ANTHROPIC_API_KEY`
4. `apiKeyHelper` script output
5. `CLAUDE_CODE_OAUTH_TOKEN`
6. Anthropic profile and federation credentials
7. Subscription OAuth credentials from `/login`

If your organization has you sign in to its LLM gateway with your company account, that sign-in replaces items 2 through 7. While you're signed in to a Claude apps gateway, model requests use the gateway token instead of anything on this list.